# Worked example: analytics reads through the self-hosted Agent Proxy

A team wants sessions to read Cloud Storage objects with `GET` requests and run BigQuery queries, using tokens that the self-hosted Agent Proxy creates as its own Google Cloud service account.

**Entry.** The proxy's secrets file gets this entry, and the team restarts the proxy:

```yaml
gcp-access:
  identity: gcp_access_token
  allowed_hosts: [storage.googleapis.com, bigquery.googleapis.com]
  scopes: [https://www.googleapis.com/auth/cloud-platform]
```

**Credential.** Someone with permission to manage the whole organization, which has an unrevoked, unexpired Agent Proxy key, adds a new custom connector to a Claude Tag bundle on claude.ai. Both hosts go in **Allowed websites**. Under **Credential type**, the **Self-hosted agent proxy** group offers **GCP workload identity access token**. **OAuth scopes (optional)** can stay empty here only because the entry allows the default `cloud-platform` scope shown above; any scope typed in must come from the entry's list. Clicking **Connect** saves it.

**Roles.** Access is granted per bucket and per dataset, with no admin roles. Running queries also takes BigQuery Job User on a project. Any bucket that sessions can write to gets uniform bucket-level access and public access prevention.

**Blocks.** A workload of only S3 reads, Google Cloud `GET` reads, and BigQuery queries suits the strictest best-effort blocking:

```
SELF_HOSTED_AGENT_PROXY_BLOCK_DANGEROUS_CLOUD_CALLS=all
```

Sessions that write, call other AWS services, or send Google Cloud `POST` calls would need `secrets,credentials,compute,storage` instead, which drops the `read-only` type.

**Remaining gap.** Even under `all`, a BigQuery job can export data or write to any dataset or bucket that gives the identity write access. The team grants no BigQuery roles beyond BigQuery Data Viewer and BigQuery Job User. Those two still permit exports, so VPC Service Controls limit where data can go.